Having finished the HTML page for a chart, a backend engineer is unsure how the server connects a tool to that page so the chart appears when the tool runs.

The display-only chart template in the `build-mcp-app` skill, part of the mcp-server-dev plugin in anthropics/claude-plugins-official, registers the tool with `registerAppTool`, passing the server, a tool name, a config object and a handler. The config carries a `description`, an `inputSchema`, and the link to the widget's HTML, given as `resourceUri` under `_meta.ui`:

```typescript
registerAppTool(server, "show_chart", {
  description: "Render a revenue chart",
  inputSchema: { range: z.enum(["week", "month", "year"]) },
  _meta: { ui: { resourceUri: "ui://widgets/chart.html" } },
}, async ({ range }) => {
  const data = await fetchRevenue(range);
  return {
    content: [{
      type: "text",
      text: `Revenue is up ${data.change}% over the ${range}. Chart rendered.\n\n` +
            JSON.stringify(data.points),
    }],
  };
});
```

Here `ui://widgets/chart.html` names the page, and the handler receives the chosen `range` and returns a summary followed by the data points.